**First time configuring a Claude Managed Agents environment. How do I decide between the network policy types?**

Start from what the container should be able to reach when you have configured nothing else. There are two policies for outbound traffic, also called egress.

`limited` denies by default. You opt in to access through `allowed_hosts` for specific hosts, `allow_package_managers` for registries such as PyPI and npm, and `allow_mcp_servers` for the agent's configured MCP server endpoints. It suits jobs whose destinations you can name.

`unrestricted` gives full egress, with one exception: a general safety blocklist still applies.

The choice reaches the web tools too. `limited` applies `allowed_hosts` to `web_search` and `web_fetch`, while `unrestricted` does not limit them. In a self-hosted environment, the `networking` block does not apply, because you control egress.